# Questions and answers: organization features in the Anthropic CLI

**When did the Anthropic CLI (`ant`) start supporting Claude Tag, and for whom?**
Version 2.3.0 (2026-10-23) added Claude Tag endpoints for Claude Enterprise organizations. Version 2.9.0 (2026-11-10) then added `reply_mode` to the Claude Tag Slack channel settings.

**What sets a Claude Tag Bundle's instructions?**
Update Bundle does. It was added in 2.10.0 (2026-11-16), which also started returning instructions on Bundle and let the CLI fill Claude Tag bundle and target IDs from output.

**Why are some usage and cost reports called legacy?**
Version 2.2.0 (2026-10-23) marked the older reports as legacy when it added usage and cost reports by dimension.

**Can those reports be broken down by parent organization?**
Yes. Parent organization filtering and grouping were added to the usage and cost reports in 2.8.0 (2026-11-09).

**Which release brought message threads?**
Support for message threads was part of 2.2.0.

**When did User Profiles become generally available?**
That happened in 1.43.0 (2026-10-19). Enforcement status, actions and a filter followed in 2.1.0 (2026-10-21).

**Which resources gained `user_profile_id`?**
External Keys and Workspaces gained it in 2.4.0 (2026-10-26).

**Where were Google-managed data controls added?**
Version 2.14.0 (2026-11-24) added them for Google Cloud projects and for user profiles.

**What else shipped in 2.14.0?**
It added support for compliance review cases, notices and items.